**Why Claude Code telemetry shows a plugin called `"third-party"`**

The value `"third-party"` in a plugin inventory is a redaction placeholder. Claude Code substitutes it for both the plugin's name and its marketplace's name when the plugin belongs to neither the official marketplace nor the built-in bundle. Such a record also lacks a version, since the version is sent only for unredacted names whose manifest declares one. Real names appear once `OTEL_LOG_TOOL_DETAILS=1` is set. The affected attributes are `plugin.name`, `marketplace.name` and `plugin.version` on the OpenTelemetry event `claude_code.plugin_loaded`, which is logged at session start.